**Sandbox pods won't start after upgrade, Files API in use**

*Self-hosted Claude Managed Agents on Kubernetes. We copy files in and out of sandboxes through the Files API. Upgraded, and now no sandbox pods come up. Did I miss a step?*

Check whether you built and pushed the `cma-filesync` image. On Kubernetes, a deployment that uses the Files API to copy files in and out of sandboxes needs that image, and sandbox pods can't start without it. Build `cma-filesync` from the new release's archive and push it. This is a recurring task for every upgrade of such a deployment. For future upgrades, build and push the image ahead of time, while the old release is still running.